**Matching CMEK Admin API calls to Console actions**

A developer who scripts customer-managed encryption key (CMEK) setup on Claude Platform may need to explain the steps to a colleague who works in the Claude Console. When the script creates an external key through the Admin API, it performs the operation that the Console labels **Add key**. The next step, in which the script validates that external key, appears in the Console under the name **Verify**.